A new client service associate is asked to summarize a trust's private fund holdings and has no idea which details belong on each line. He wants a checklist.

The `/alts-brief` skill in Anthropic's Claude for Financial Advisors plugin contains one. For each alternative investment position it has Claude gather:

- The fund or product name and the manager
- The strategy, such as PE (private equity), private credit, real estate or hedge fund
- The structure: drawdown commitment versus evergreen/interval fund
- The commitment amount, the amount called to date, and the NAV (net asset value), each with its own as-of date
- The unfunded commitment remaining

Claude collects these by querying the connected alts platforms, which can be iCapital, Addepar or CAIS. The as-of date is recorded separately for commitment, called-to-date and NAV, so the associate can see when each figure was valued.